A Model Context Protocol (MCP) server does not have to be listed in a catalog before the experimental `mcpdo` client can reach it. A URL works as an ad-hoc HTTP/SSE target, and a command line works as an ad-hoc stdio target:

```bash
mcpdo connect https://example.com/mcp
mcpdo connect node build/index.js
```

Saved servers are reached by entry name instead, as in `mcpdo connect my-server`, and adding `--config ./mcp.json` takes the entry from a read-only config file. One command covers both kinds of target: `mcpdo connect`.